**Which platform is most limited for the SDK's refusal fallback?**

*Building a compatibility matrix, and I'd like to start from the tightest constraint.*

Start with Microsoft Foundry (hosted on Azure). Its list for client-side fallback, the SDK middleware that retries a refused request on the next model you name, is the shortest of any platform. Five models are supported there, in beta on the Messages API: Claude Opus 5.5, Claude Opus 5, Claude Sonnet 5.6, Claude Sonnet 5.5, and Claude Haiku 5.5. No Claude Fable or Claude Mythos model appears, and neither does Claude Opus 5.6. Give Microsoft Foundry (hosted on Anthropic) its own row in the matrix, because it lists the same twelve models as the Claude API.